**Handle a wait call even when a tool call is mandatory**

A loop that requires a tool call from Claude shouldn't assume that the returned call names one of its ordinary tools. With async tools on the Claude Messages API, the wait tool is a possible pick. Whether the requirement can be imposed at all is a separate matter, decided by the model and the thinking setting in the request. Both points apply to forcing tool use in combination with async tools.